Twenty-one composable agent skills, meant to bring software engineering discipline into AI-assisted development, are bundled in one Claude marketplace plugin. The skills cover practices such as test-driven development, code review, domain modelling and the generation of specs and tickets. That plugin is Matt Pocock's Skills, and its marketplace page is claude.com/marketplace/plugins/mattpocock-skills.